The chat log viewer for a climbing gym's assistant uses one text column for both directions. Questions save cleanly, but replies fail validation because they arrive as lists.

The Claude Messages API treats the two directions differently. In a request, a message's `content` may be a plain string or an array of blocks. In a response, `content` is an array of blocks, surrounded by metadata, as in this Claude Opus 5.6 reply:

```json
{
  "id": "msg_01XFDUDYJgAACzvnptvVoYEL",
  "type": "message",
  "role": "assistant",
  "content": [{"type": "text", "text": "Hello!"}],
  "model": "claude-opus-5-6",
  "stop_reason": "end_turn",
  "stop_sequence": null,
  "usage": {"input_tokens": 12, "output_tokens": 6}
}
```

The viewer displays the `text` value of blocks whose `type` is `text`. It should select by type, because a `text` block can follow a `thinking` block. The full array is stored too, since continuing the conversation sends it back unchanged.